# What the toolset version fixes and what you configure

Declaring `computer_toolset_20260801` on the Claude API divides responsibility in a particular way. Some properties of the computer use tool are settled by the version string, some follow from what your application returns, and a few are yours to set.

The version settles the member names. Members are the 17 individual actions, such as `type`, `scroll` and `zoom`, and since their names are fixed, the entry has no `name` parameter.

Your screenshots settle the geometry. Claude's coordinates are always expressed in the pixel space of the screenshots that your application sends back. The entry therefore takes no display width, height or number.

Earlier tool versions carried this information as parameters, and the toolset refuses them. If `name`, `display_width_px`, `display_height_px`, `display_number` or `enable_zoom` appears on the entry, the API answers with an `invalid_request_error`. The last of these is obsolete because zoom is now a member tool, controlled like any other.

What remains under your control per member lives in `configs`, an object whose keys are member names. Each member accepts two settings. `enabled` starts as `true` for every member, including `zoom`, and `defer_loading`, used with tool search, starts as `false`. Naming one member leaves the other 16 at their defaults.

Consider a remote desktop whose capture code cannot produce zoom images. Its entry turns that member off and also marks the toolset definition as a prompt caching breakpoint:

```json
{
  "type": "computer_toolset_20260801",
  "configs": {
    "zoom": { "enabled": false }
  },
  "cache_control": { "type": "ephemeral" }
}
```

Withholding `zoom` this way is preferable to leaving it enabled and returning an error whenever it is called.